The background service, which Claude Code relies on to open and dispatch background sessions in agent view (`claude agents`, research preview), got three startup improvements in v2.1.246. When its process died after printing an error, Claude Code reported the failure and quoted the service's first error line. If the machine slept during startup, Claude Code retried the start once instead of failing. For a newly started service that was alive but slow to accept connections, the wait grew from 45 seconds to about two minutes.